A technical recruiter at a manufacturer had spent months trying to fill a role maintaining programs written in a language few engineers still learn, and the last person she placed needed long training before contributing. She raised it with the IT director, unsure whether it mattered beyond staffing. According to Anthropic's Code Modernization Playbook, it does. The playbook lists trouble hiring and onboarding engineers for legacy technologies as a signal of readiness for code modernization, alongside its rule of thumb that more than 40% of a team's time going to maintenance points toward modernizing. Its reasoning is about cost: when recruiting drags on for months and new hires require extensive training on obsolete languages, keeping things as they are often costs more than investing in modernization.